**I wrote my Claude Code status line in Python. How do I pick the cache location and tell when it's too old?**

Place the file in the directory returned by `tempfile.gettempdir()` and name it after the session. The session ID arrives in the JSON that Claude Code writes to the script's stdin:

```python
import json, sys, os, tempfile, time

data = json.load(sys.stdin)
session_id = data['session_id']

CACHE_FILE = os.path.join(tempfile.gettempdir(), f"statusline-git-cache-{session_id}")
CACHE_MAX_AGE = 5  # seconds

def cache_is_stale():
    if not os.path.exists(CACHE_FILE):
        return True
    return time.time() - os.path.getmtime(CACHE_FILE) > CACHE_MAX_AGE
```

The cache counts as stale when the file doesn't exist or when its modification time is more than `CACHE_MAX_AGE` seconds in the past. Run your git commands only when `cache_is_stale()` returns `True`. Don't substitute `os.getpid()` for the session ID, since it changes on every invocation.